**Q: I disclosed that AI wrote my MCP patch, so it can't be closed on AI grounds, right?**

It still can. The Model Context Protocol (MCP) project reserves the right to close a submission in two situations. One is when the submission appears not to follow the AI disclosure policy, which requires declaring AI assistance and its extent. The other is when the author does not clearly understand the changes being proposed. Disclosure addresses only the first. If an agent produced a patch and you cannot explain what it does, the MCP project may close it even though you were open about the AI use. Make sure you understand the change yourself before you submit it.